**We ported our eval from another project, and it has years of use behind it. Does Step 0.5 cover whatever vetting remains?**

Only part of it. An eval made outside `/claude-api build-eval` hasn't been through the eval audit, a checklist that examines the cases, the runner and the grader. So `/claude-api hillclimb`, the flow for iteratively improving a Claude-powered app against a fixed eval, runs that audit on your eval before the loop starts. Step 0.5, "Prove the eval can be climbed", is the must-pass subset of the audit: the checks that have to succeed before round 1. It is not the whole list, so treat the full audit of your ported eval as still owed.